**"Couldn't connect to Microsoft Graph" in Claude for Outlook**

This setup-screen message in the Claude for Outlook add-in has two possible meanings: access to your mailbox has not been approved yet, or sign-in failed for some other reason. Microsoft Graph is the route through which the add-in reads mail and calendar data. Start by selecting Retry, and finish the Microsoft sign-in if a window opens. When that window reads "Need admin approval", your Microsoft 365 administrator has to approve access for your organization.